**Worked example: finding the Anthropic Java SDK version that covers four requirements**

A team on version 3.1.0 of the Anthropic Java SDK maintains two services in one repository with a shared SDK version. Service A sends messages and streams the replies. Service B runs on Amazon Bedrock. Which release does the repository need?

*Requirement 1: Service A should loop over streamed events directly.* `StreamResponse`, the SDK's type for a streamed response, became iterable in 3.3.0 (2026-10-23). With `stream` holding a `StreamResponse`:

```java
for (var event : stream) {
    System.out.println(event);
}
```

The running minimum is 3.3.0.

*Requirement 2: Service A should use `claude-fable-5-2`.* The SDK added that model, together with `claude-mythos-5-2`, in 3.7.0 (2026-11-09). The minimum rises to 3.7.0.

*Requirement 3: Service B should reach Bedrock through an existing VPC interface endpoint.* Releases before 3.13.0 (2026-11-23) cannot do this, because `BedrockBackend` always used `https://bedrock-runtime.<region>.amazonaws.com`. Version 3.13.0 allowed a custom address through `BedrockBackend.builder().baseUrl(...)`, or through `ANTHROPIC_BEDROCK_BASE_URL` combined with `fromEnv()`. Signing continues to use the configured region. The minimum is now 3.13.0.

*Requirement 4: Service B should use Claude Managed Agents on Amazon Bedrock.* Support arrived in 3.16.0 (2026-12-01).

*Answer.* The repository needs 3.16.0 or later. That release also added the `storage_not_ready` error code and stopped deriving the JSON schema of an output or tool class more than once.